A second Kubernetes cluster joining a Claude Enterprise MCP tunnel doesn't always need a fresh certificate authority (CA). Ask whether the CA that you made earlier is still active on the tunnel, and whether setup has refused it. If it's active and was not refused, two steps drop away: generating a CA, and having an Owner add it to the tunnel. You deploy the existing `ca.crt` and `ca.key` instead. This reuse belongs to the "Your own CA" certificate option and covers a CA that was created for that option.